**I logged in with my claude.ai account ages ago, yet Claude Code says `/voice needs a Claude subscription`. Why?**

Having logged in isn't enough: the `/voice` dictation command is available only while a claude.ai account is your *active* sign-in. Several things take precedence over that sign-in when they are in use:

- `ANTHROPIC_API_KEY`
- `ANTHROPIC_AUTH_TOKEN`
- an `apiKeyHelper` setting
- a third-party provider

If one of these applies, remove it and restart Claude Code. If you aren't signed in with a claude.ai account at all, run `/login`. The same explanation and fixes cover the related message `/voice isn't available with <provider>`.